**The model I use allows 600 images per request, yet my big batches fail well before that. Why?**

The image count isn't the only ceiling. A request also has a size limit, which is 128 MB on the first-party Claude API, and other platforms set their own. That limit can be reached before the 600th image.

For many images, consider the Files API: upload each image once and reference it by the returned `file_id`, which keeps the request payload small. With the Python SDK, where `file_upload` is the result of `client.files.upload`, the block looks like this:

```python
{"type": "image", "source": {"type": "file", "file_id": file_upload.id}}
```

Even then, requests with many large images can fail short of 600, so reduce dimensions or file sizes, for example by downsampling, before uploading. Amazon Bedrock and Claude Models on Google Cloud (Google managed) accept only base64 sources.